**`/telegram:configure` in the Claude Code Telegram plugin**

`/telegram:configure` gives the Telegram plugin's MCP server its bot token. The user runs it in Claude Code, followed by the token from @BotFather:

```
/telegram:configure 123456789:AAHfiqksKZ8...
```

The command writes `TELEGRAM_BOT_TOKEN=...` to `~/.claude/channels/telegram/.env`. Two alternatives exist: writing that file by hand, or setting the variable in the shell environment. When the variable is set in the shell, the shell value takes precedence.